**Issue references inside code formatting in Claude Code**

*Right format, still no link. Claude put the owner/repo#123 reference in a code block. Does that matter?*

It does. Claude Code leaves every issue reference inside a code span (a short piece of inline code within a sentence) or a code block as plain text, and that holds even when the reference has the correct two-part `owner/repo#123` form.

To get a clickable link in your interactive session, ask Claude to mention the issue in ordinary prose with no code formatting around it. The other conditions still apply: the terminal has to support hyperlinks, the reply can't be longer than about 1,000 lines or 100,000 characters, and your git remote can't be on bitbucket.org, codeberg.org, or gitea.com.